The `recall` tool in KoalaFix, the shared team memory connector in the Claude marketplace, answers what the team already knows. Its reply opens with a verdict and then gives the facts, notes and teammates' work. Calling `recall` does not edit saved facts or notes. It does have side effects, though: it logs what was read, extends the user's own work leases, and can flag repeated team searches that went unanswered.